A consultant helping a client evaluate finance plugins is filling in a comparison sheet. One column asks what kinds of information each plugin can fetch, and the client runs its planning in Cube.

For that column, the Cube Software listing in the Claude marketplace shows ten retrieval tools on the Cube MCP server, the connection between Claude and Cube. All of them start with `get_`:

```
get_change_history
get_chart_of_accounts
get_dashboard
get_dimension_children
get_drilldown_data
get_financial_slice_of_data
get_formula_syntax
get_planning_table_data
get_planning_table_schema_options
get_widget_settings_schema
```

The names span change history, the chart of accounts, dashboards, dimensions, drilldown data, financial slices, formula syntax, planning tables and widget settings. The consultant can pair them with the abilities that the listing describes, such as exploring the chart of accounts and drilling from any number to the transactions behind it.